# Worked Example: One PDF, Two Signers, Using RIA Sign

Suppose Ana has an agreement saved as a PDF and needs signatures from Bruno and Carla. She uses RIA Sign, a plugin that sends documents for electronic signature via WhatsApp and tracks them from Claude.

**Step 1: Sending.** RIA Sign can send a PDF to one or more signers, so a single request covers both people. Ana sets the signing order to put Bruno first and Carla second. Identity checks by selfie and ID photo are optional, and she decides whether to include them.

**Step 2: Signing.** The request reaches Bruno on WhatsApp. He can sign inside a native WhatsApp Flow or on a mobile web page. He needs no account and installs no app, and the same holds for Carla.

**Step 3: Following up.** Ana asks Claude for the status of the envelope, meaning the signature request that she sent. If Carla has not yet signed, Ana can send a reminder. Had Ana changed her mind about the agreement, she could cancel the envelope instead.

**Step 4: Collecting the result.** After both have signed, Ana downloads the signed PDF from Claude. Like every document completed through RIA Sign, it gets a certificate page that holds an audit trail, an RFC 3161 timestamp, a server signature and a public verification link.

Ana can also ask Claude at any point to list her RIA Sign contacts, templates and usage.